**Fastest path or full control when starting with Zoom RTMS**

Someone seeking the quickest start with Zoom Realtime Media Streams (RTMS) is directed to the SDK Quickstart, and someone needing full control is directed to the Manual WebSocket guide. The advice reflects Zoom RTMS SDK v1.x together with the official documentation as of 2026, which is the stated basis of the document giving it. That document is the zoom-rtms skill, part of the Zoom Plugin in the anthropics/knowledge-work-plugins GitHub repository.